A 5-to-10-minute wait and then extended back-and-forth was once what it took to settle certain customer support issues at Lyft. Anthropic's case study says those issues are now resolved in seconds. The change comes from Lyft's AI assistant running on Claude, which addresses riders and drivers by name and looks into the particular circumstances of each case.